**PATH entries that are passed over on Windows**

Relative entries and UNC entries on PATH, along with links that lead onto a network share, are skipped when Claude Code looks on Windows for a program it launches on its own, such as git. PATH changes made through settings, on the other hand, are now picked up by that search. Both behaviors date from Claude Code 2.1.321.